Lena works on the chat front end of the Claude Agent SDK email-agent demo. She must draw each button the agent offers, and she needs to know where its text, its look and its inputs come from.

All of that is in the TypeScript `ActionInstance`, which the agent creates during conversation by supplying parameters to an action template (the reusable pattern behind a one-click Action).

```typescript
{
  instanceId: "act_abc123",
  templateId: "send_payment_reminder_acme",
  label: "Send payment reminder to ACME Corp for Invoice #2024-001",
  description: "Invoice #2024-001 ($5,000) is 15 days past due",
  params: { invoiceNumber: "INV-2024-001", daysPastDue: 15 },
  style: "primary",
  sessionId: "session_xyz",
  createdAt: "2025-01-06T10:30:00Z"
}
```

`label` is the agent-generated button text, and `params` are passed to the template's handler. `instanceId`, `templateId`, `sessionId` and `createdAt` are also required. Lena's code has to cope with two optional fields: `description`, and `style`, which is `"primary"`, `"secondary"` or `"danger"`.